A finance director at a young software company has watched usage climb for months, and the bill for generated text is climbing with it. Her product team fears that a cheaper model will make customers less happy, so she wants an example of a company that cut spending without that loss.

Anthropic's customer story about Gamma, an AI-powered presentation platform, describes such a case. Gamma went viral after launching in March 2023, and its team grew concerned about quality and costs as it scaled. According to Anthropic, Claude helped Gamma lower costs while increasing user satisfaction by 30% and free-to-paid conversions, meaning free users who become paying ones, by 20%. Gamma got there by running an A/B test, a comparison of two versions, of Claude 3 Haiku against its existing solution and then shipping the new version of its app to production.